**Q: Fewer workspaces means less admin work for me. Why does everyone say to spin up another one for EFS when our existing setup is fine?**

For Enterprise Frontier Safeguards (EFS), a beta feature, the guidance on Claude Platform on AWS is to create a new workspace for it, and that holds even if your organization already runs several. Keeping things minimal by using the Default Workspace won't work either, because the Default Workspace can't use EFS at all. Plan for one fresh workspace, created on the Workspaces page of the Claude Console (https://platform.claude.com/settings/workspaces). Remember that EFS covers every request to every model in a workspace where it's on, so send that workspace only the traffic you want covered.